An operations manager at a camping-gear rental service can open review cases in the company's Claude storage bucket, but saving a reply fails because her permissions are read-only. For an Amazon S3 bucket set up for Enterprise Frontier Safeguards (EFS), writing responses takes these additions to her own IAM policy:

- `s3:PutObject` on `review-responses/*`
- `kms:GenerateDataKey` and `kms:Decrypt` on the bucket's KMS key

The resources that the EFS Terraform file created stay as they are. How she uploads matters too: a response goes under `review-responses/` with the bucket's default encryption. If her upload tool names some other KMS key, Anthropic cannot read the response, so that setting should be left off.